The Apache License, Version 2.0 covers contributions to anthropics/anthropic-sdk-php, the GitHub repository of the Anthropic SDK for PHP. CONTRIBUTING.md puts it this way: "By contributing to this repository, you agree that your contributions are licensed under the Apache License, Version 2.0". It refers readers to the repository's LICENSE file.